**Cleaning up a folder without losing files by surprise**

Grace, a bookkeeper, has a downloads folder full of duplicate invoices. She has always duplicated the whole folder before letting any tool tidy it, worried that something would vanish while she wasn't looking. Claude Cowork includes deletion protection for this case: Claude requires her explicit permission before it permanently deletes any files. When the cleanup reaches a deletion, a permission prompt appears, and Claude is not allowed to perform it until Grace selects "Allow." That gives her a moment to check the request before anything is permanently removed. Because the invoices are local files, she needs a paid Claude plan and the Claude Desktop app for macOS or Windows open and connected while the task runs, since Claude reaches her computer through that app.